The 1-hour cache duration is a prompt caching option in the Claude API that replaces the 5-minute default lifetime. It suits Claude Opus 5.6 agents, which can be more likely to run long commands or tests, during which a 5-minute cache can expire. In Anthropic's testing, tasks with long commands cost about 20–25 percent less with the 1-hour cache. Writes to it are priced higher, so use it when commands outlast 5 minutes and choose the duration according to the workload.